**Q: What are the signs that I've outgrown a single agent or a handful of subagents and should ask Claude Code for a dynamic workflow?**

Look for any of three. First, the task is too big for one context window, with many items or many source documents. Second, it needs verification that you can't afford to have skipped. Third, it is a process you expect to repeat.

A dynamic workflow is a JavaScript script, written by Claude and run by the Workflow tool, that spawns subagents in parallel or in stages. Fact-checking many claims against several documents is a typical fit. The trade-off is tokens, because many subagents use substantially more of them. Below that line, single agents and subagents remain the right tools.